Yesterday the maintainer of a concert-listings bot rescued a stuck run by correcting a bad web search setting on that one session. Today a fresh session has stopped with the same error.

Only half of the repair was done. When a Claude Managed Agents session emits `session.error` and goes `idle` because a `web_search` or `web_fetch` setting is no longer valid, the fix has three steps:

1. Send a session tools update with the corrected setting, which repairs that session.
2. Update the agent with the same correction, because new sessions otherwise do not get the fix.
3. Send a new `user.message`, since the session does not retry by itself.

The corrected settings are validated on both updates, so a domain list that still breaks a rule returns a 400 `invalid_request_error` naming the list and the zero-based index of the entry.